After six commits on a feature branch, a mobile developer wants a review of all of the work before opening a pull request. Claude Code 2.1.329 changed `/code-review` with no target so that, on most models, it reviews the whole branch against the default branch. The release also fixed the command losing the diff on multi-commit branches.

```
/code-review
```

Her teammate reviews existing pull requests instead, using either a pull request URL or this form:

```
/code-review <pr number> --fix
```

For those two cases, 2.1.329 changed what happens when the diff can't be fetched. If `gh pr diff` is refused or fails, `/code-review <pr number> --fix` and `/code-review` given a pull request URL stop without reviewing.